A digital services lead at a transport ministry has been told that the ministry's cloud provider already gives it access to Claude. Her teams are not using it yet, and she wants a session that explains where a department like hers should begin.

Anthropic listed a webinar for this position, titled "Best Practices for Government: Expanding Claude Across Your Department". It was scheduled for January 20, 2027, from 3:00 to 4:00 PM GMT. The intended audience is government departments that can already reach Claude through their cloud provider and now want to bring it to their teams, which matches the ministry's starting point. The listing put the question as "Where do you start?" Its featured speakers, all from Anthropic, were James Lowe and Aidan Patrick, each a Member of Technical Staff, and Nini Mishra of Public Sector Customer Success.